Something said in Monday's standup can still be referred to on Thursday with nobody restating it, because Claude's context in Slack can draw on earlier conversations and on memory scoped to the channel. That memory spans threads and days within the channel. Anthropic lists it as a feature of Claude Tag, the product for tagging @Claude in Slack.